# Worked example: a TypeScript Agent SDK service that won't launch Claude Code in a container

A team packages a service built on the TypeScript Claude Agent SDK into a container image. At startup, iteration over the `query()` messages is rejected with this error, followed by a suggestion about libc:

```
Claude Code native binary at <path> exists but failed to launch
```

**Step 1: read the message narrowly.** It says that the binary can't run or that the directory in the `cwd` option doesn't exist. The libc text is only one candidate explanation, so the team first verifies that the `cwd` directory is present in the container. It is.

**Step 2: question the custom path.** The options still set `pathToClaudeCodeExecutable`, left over from an earlier setup that nobody depends on. The team deletes it. Without that option, the SDK locates a CLI on its own and prefers its bundled copy. The Python SDK's equivalent move is removing `cli_path`.

**Step 3: examine the bundled binary.** The error returns, now naming the SDK's bundled copy. For a bundled binary in a container image, the usual explanations are a mismatch with the container's architecture, a mismatch with its libc, or an execute permission lost during the image build. The team discovers that the image reuses an SDK install made on a machine with a different architecture.

**Step 4: fix the build.** Two remedies apply to a failing bundled binary. One is to reinstall the SDK during the image build so that the bundled binary matches the container's platform. The other is to rebuild the image for the architecture it runs on. The team adds the install of `@anthropic-ai/claude-agent-sdk` to the image build, and the service starts.